**Moving between pages of Managed Agents sessions on Bedrock**

When sessions span more than one page, a client of the beta List Sessions (Amazon Bedrock) endpoint for Claude Managed Agents moves through them with cursors: opaque strings matching `^page_[A-Za-z0-9_-]+$` that are sent back in the `page` query parameter. A successful 200 reply delivers them beside the sessions themselves. The forward cursor is `next_page`, which is absent or null once results run out. The backward cursor is `prev_page`, absent or null for the first page. The sessions of the current page sit in the array called `data`.